Stopping a running dev server or opening its preview became available in Claude Desktop's Code tab on 2026-06-16, when v1.13576.0 added those servers to the Background tasks panel. Media files that had previously been displayed as text, namely images, video, and audio, started to play inline, while Markdown, CSV, and image files updated on their own after Claude changed them. Those two improvements went into the Code file viewer.